# Troubleshooting: a webhook gateway receiving MCP events

These entries apply to webhook delivery under SEP-3415 (MCP Events Extension, created 2026-10-05, status Final; the current specification governs any later change). A principal is the authenticated MCP identity that owns a subscription.

**A new subscription delivers nothing yet.** Endpoint verification has to succeed before the server activates delivery. The usual mechanism is a consent handshake like those in WebSub, SNS and Event Grid.

**A second tenant is challenged for a URL that was already verified.** This is intended. The cache key is `(principal, url)`, so one principal's success does not carry over to another.

**Verification looks redundant because deliveries are signed.** The HMAC shows that a delivery matches a subscription the endpoint itself originated, which defeats third-party deception. It cannot prevent flooding, since an attacker who aims a subscription at the gateway's URL would still cause every POST to arrive. The handshake caps that traffic at one POST per `(principal, victim-url)`.

**The receiver cannot easily answer a runtime challenge.** Dashboard-registered apps and gateways able to prove control of their origin are the typical cases. Three other verification paths cover them: allowlist, out-of-band and well-known.

**The gateway cannot tell which server sent a delivery.** A symmetric HMAC secret is shared with the endpoint, so it cannot identify the sender. Allowlisting known servers requires asymmetric signatures. Servers are not obliged to offer them, because simple and serverless servers are spared the key management.

**The gateway takes the verification key from the incoming delivery.** That reduces the allowlist to trust-on-first-use. The key has to be obtained from an origin the client already authenticates.